Halfway through a run of schema checks, a database-migration agent on Claude Fable 5.2 receives a surprising tool output, and its code immediately asks Claude to work harder. The next few steps show no change, which only arrives once the engineer types a new message.

That timing is expected. The code uses the Claude API's per-message effort (beta `mid-conversation-output-config-2026-07-01`, subject to platform availability), a system message with empty content:

```json
{"role": "system", "content": [], "output_config": {"effort": <level>}}
```

It changes effort for later turns without the messages-cache invalidation that a top-level `effort` change causes. When it is placed after a turn made up only of `tool_result` blocks, however, the change waits for the next user turn that carries new input. The agent should not count on the new level while tool results alone drive the loop, and it should keep the message where it was added.